`ExpiresInSeconds = 86400` placed beside `File` in a `FileUploadParams` makes a Claude Files API upload expire one day after it is uploaded. The Anthropic C# SDK (12.41.0 or later, no beta header) then reports the expiry time in `ExpiresAt` on the returned `FileMetadata`. Allowed values run from 3,600 to 7,776,000 seconds, the setting can't be changed later, and expiry isn't a guaranteed-deletion control.

```csharp
FileMetadata temporary = await client.Files.Upload(new FileUploadParams
{
    File = new BinaryContent
    {
        Stream = File.OpenRead("doc.pdf"),
        FileName = "doc.pdf",
        ContentType = new("application/pdf"),
    },
    ExpiresInSeconds = 86400,
});
Console.WriteLine($"{temporary.ID} {temporary.ExpiresAt}");
```